# Comparing Feature Entry Points in the Zoom Video SDK for Web

In the Zoom Video SDK for Web, a JavaScript library for custom video sessions, several features are reached through accessor methods that give the app a dedicated client. Screen sharing is started by its own methods. This comparison follows the `video-sdk/web` skill of the Zoom plugin in Anthropic's knowledge-work-plugins repository.

| Feature | Entry point | Notes |
|---|---|---|
| Chat | `getChatClient()` | Returns the ChatClient, for sending and receiving messages |
| Cloud recording | `getRecordingClient()` | Returns the RecordingClient; host only |
| Live captions | `getLiveTranscriptionClient()` | Returns the LiveTranscriptionClient |
| Command channel | `getCommandClient()` | Must be called after `client.join()` |
| Receiving a screen share | `startShareView()` | Used with the `active-share-change` event |
| Sending a screen share | `startShareScreen()` | Element type must be checked |

Chat carries in-session messages, whereas the command channel provides custom signaling between participants. The command channel has three setup rules. The accessor is called after the join, listeners are registered after the join and not before, and the Web method is `getCommandClient()`, not `getCmdChannel()`. Its reach is also limited to one session. It does not span different sessions, so a sender and a receiver must both be in the same one.

The two directions of screen sharing differ in what accompanies the main call. The receiving side pairs `startShareView()` with an event, `active-share-change`. The sending side pairs `startShareScreen()` with a check, `isStartShareScreenWithVideoElement()`, whose result determines the correct element type.